**Q: With Zoom Meeting SDK local recording on Windows, I believe the permission check has to wait until the app has actually entered the meeting. Can you confirm?**

Confirmed. The meeting status must be `MEETING_STATUS_INMEETING` before the app checks whether it may record. The local-recording guide in the partner-built Zoom plugin, part of Anthropic's knowledge-work-plugins repository, lists this permission timing first among its common pitfalls. Its sample code follows the rule by setting up recording and running the check from a handler named `onInMeeting`. The check itself is a call on the `IMeetingRecordingController`:

```cpp
// false = local recording, 0 = current user
SDKError err = g_recordController->CanStartRecording(false, 0);
```